Three targets are available for a follow-up question that Claude appends to a substantive answer. One is missing context, something the answer had to guess. Another is a reasoning step or assumption, which the user is invited to probe. The third is a fact or figure, where the question asks how it could be checked or how it lines up with the user's own data. Each question should take one of these roles, according to Anthropic's discernment-nudge skill in the anthropics/skills GitHub repository.